Sellers on a used-car marketplace paste free-form ads, and the site extracts make, year, mileage and color as JSON. An ad that never mentions mileage ends up listed at 60,000 miles. Meanwhile `color`, which the developer left optional, is absent from a record whose ad clearly says "red".

Both symptoms trace back to schema design in structured outputs on the Claude API, on supported models such as `claude-haiku-5-5`. When a required property can't be `null` and the input has nothing for it, Claude might invent a value. When a property is optional, Claude might skip it even though the input supplies a value.

One pattern handles both cases. List `mileage` and `color` in the schema's `required` array, and allow `null` for each, because an ad might omit them. The site can then display `null` as "not stated".